A bootcamp instructor would like Claude Code to act more like a teacher for her students. She is ready to write and maintain a file that reshapes its behavior.

She may not need one. Output styles are files that inject instructions into Claude Code's system prompt, and some come built in. Anthropic's June 18, 2026 article "Steering Claude Code" advised checking the built-in styles before writing a custom one. It said Proactive, Explanatory and Learning cover the most common needs, which it listed as autonomy, teaching mode and collaborative coding, without anyone having to maintain a style file. A custom style also drops Claude Code's default software-engineering instructions unless `keep-coding-instructions: true` is set in its frontmatter. The instructor should look at the three built-in styles first.